**Checking retention before adopting a newer Claude model**

Before a team points its Claude API integration at Claude Mythos 5.1, it should know how its organization retains data. Thirty days of retention is mandatory for that model unless the organization qualifies for zero data retention with it. The same holds for Claude Mythos 5 and 5.2, Claude Fable 5, 5.1 and 5.2, and Claude Opus 5.6. If the organization has standard data retention, the requirement is met already. Anthropic's term for models under this rule is Covered Models.